**Extension identifier in MCP**

An extension identifier is the unique name of a Model Context Protocol (MCP) extension, an optional addition to the specification. SEP-2133 (created 2025-01-21) gave it this format:

```
{vendor-prefix}/{extension-name}
```

Two examples are `io.modelcontextprotocol/oauth-client-credentials` and `com.example/websocket-transport`. The naming rules are the ones that apply to MCP `_meta` keys, with a single exception: an extension identifier must include its prefix. SEP-2133 is a Final, historical document, and the current MCP specification is authoritative.